**Retrying Archive Tunnel**

Archive Tunnel (`POST /v1/tunnels/{tunnel_id}/archive` in the Claude API) handles a retry against an already-archived MCP tunnel by changing nothing and returning the tunnel. The original archival is irreversible and stays in effect. The endpoint belongs to the Tunnels API, which is in research preview, requires the `anthropic-beta: mcp-tunnels-2026-06-22` header and may change without a deprecation period.